**How does the algorithmic-art skill make a random piece repeatable?**

It requires seeded randomness, which it calls the Art Blocks pattern. A seed is a starting value for the randomness, and Anthropic's algorithmic-art skill in anthropics/skills tells Claude always to use one for reproducibility. The seed can be a fixed number or a hash from user input. In p5.js it is passed to both `randomSeed` and `noiseSeed`:

```javascript
// ALWAYS use a seed for reproducibility
let seed = 12345; // or hash from user input
randomSeed(seed);
noiseSeed(seed);
```

The skill's pattern includes both calls with the same `seed` value. Its stated standard for reproducibility is that the same seed always produces identical output.